A dashboard for a used-car marketplace shows a countdown labeled "Claude API quota resets in 41 seconds." The developer built it so that listing editors would know when to resubmit descriptions, and the editors have learned to click together when it reaches zero.

The countdown describes something the Claude API does not do. Rate limiting there uses the token bucket algorithm: capacity is continuously replenished up to the organization's maximum limit, with no reset at fixed intervals. Some capacity returns while the clock is still running, and the top of the minute brings no fresh allotment. Because refilling stops at the maximum, a quiet hour does not bank anything beyond it.

The marketplace can drop the countdown and release the editors' requests steadily from a queue. Short bursts like the synchronized clicking can exceed the limit and trigger rate limit errors.